# How to Send a First Zoom Team Chat Message as a User

These steps cover a user-type Zoom Team Chat integration, meaning one built on the Team Chat API. They follow the Team Chat get-started guide in the partner-built Zoom plugin, found in Anthropic's `knowledge-work-plugins` GitHub repository.

**1. Create the app.** In Zoom Marketplace, create a General App (OAuth). Configure its scopes and feature settings, and then collect the credentials from the app config.

**2. Implement the OAuth code flow.** Two Zoom OAuth endpoints are involved, and each has its own role:

```
authorize:      https://zoom.us/oauth/authorize
token exchange: https://zoom.us/oauth/token
```

Use the first URL for authorization and the second for the token exchange. The guide lists using these endpoints correctly as a separate item, and it points to `examples/oauth-setup.md` for this part.

**3. Call the message endpoint.** Send the message with this request, passing a bearer token (the access token presented with the call):

```
POST /v2/chat/users/me/messages
```

The guide's companion file for sending is `examples/send-message.md`.

**4. Run a minimal smoke test.** A smoke test is a small first check that the basic path works. For the user type, the guide recommends sending one plain text channel message. The equivalent check for a bot-type integration, which uses the Chatbot API, is one plain text bot message.

**5. Add advanced features afterward.** Buttons, forms and slash commands come after the smoke test in the guide's order of work.